**Q: We run Code Review plus another review bot. Will PR Steward chase every single thing they flag?**

No, PR Steward is selective, and the rule depends on the bot. For Code Review, one of the Claude Ship agents along with PR Steward and Claude Approvals, it works on the findings that Code Review marks **Important**. For other review bots, it works on lint findings and bugs. So on a GitHub pull request with comments from both of your bots, expect PR Steward to take up Code Review's Important findings and the other bot's lint findings and bugs. PR Steward is in public beta on Claude Team and Enterprise plans.